# Version Checklist: Initialize and Interrupt Responses in the TypeScript Agent SDK

Several parts of the initialize response (`SDKControlInitializeResponse` and its wrapper) and the interrupt receipt (`SDKControlInterruptResponse`) depend on version. The SDK version tracks the bundled Claude Code version, so a Claude Code requirement means the SDK release with the same patch number or later.

| Feature | Minimum | On older versions |
| :- | :- | :- |
| `interrupt()` resolves with `{ still_queued: string[]; cancelled?: string[] }`, advertised as `interrupt_receipt_v1` | Claude Code v2.1.205 | Empty success payload; `interrupt()` resolves to `undefined` |
| `fast_mode_state` always reported, with `fast_mode_disabled_reason` when fast mode is blocked | Claude Code v2.1.219 | State omitted when fast mode was unavailable; never a reason |
| `cancel_queued: true` on a raw `interrupt` control request, advertised as `interrupt_cancel_queued_v1` | Claude Code v2.1.219 | Field ignored; queued messages run as usual |
| `hooks_applied` | Agent SDK v0.3.238 | Field never present; `hooks` ignored on every repeated initialize |
| `pending_permission_requests` always on a successful `initialize` response wrapper, empty if nothing is unresolved | Claude Code v2.1.268 | Could be omitted |
| `claude_code_version` | Agent SDK v0.3.296 (bundles Claude Code v2.1.296) | Not available |

Both interrupt capabilities appear in `SDKSystemMessage.capabilities`. `cancel_queued` is for clients that drive the control protocol directly: pending messages are reported under `cancelled`, `still_queued` is empty, and none of them run.

Anyone parsing the wire protocol should take a missing `pending_permission_requests` to mean an older CLI. It doesn't prove that nothing is pending.

To learn which CLI runs the session's turns before the first one starts, read `claude_code_version` from `initializationResult()`; it matches the value in the `SDKSystemMessage` init message. An `undefined` value with `pathToClaudeCodeExecutable` set calls for pointing that path at Claude Code v2.1.296 or later.